**Scoring scRNA-seq integration with metrics instead of plots**

To compare integration results with quantitative metrics rather than by looking at PCA and UMAP plots, the scRNA-seq integration reference in the scvi-tools skill of Anthropic's bio-research plugin benchmarks three embeddings together. These are `X_pca`, `X_scVI` (the unsupervised scVI model) and `X_scANVI` (the semi-supervised scANVI model, which uses cell type labels). Batches come from the `batch` key and labels from `cell_type`. The tool that does this is `Benchmarker`, installed with `pip install scib-metrics`.

```python
from scib_metrics.benchmark import Benchmarker

bm = Benchmarker(adata, batch_key="batch", label_key="cell_type",
                 embedding_obsm_keys=["X_pca", "X_scVI", "X_scANVI"])
bm.benchmark()
bm.plot_results_table()
```